Does a Go request that says nothing about reasoning get reasoning anyway? With the Claude API, the model ID settles it. Claude Sonnet 5.6, Claude Opus 5.6 and Claude Opus 5.5 keep thinking (Claude's internal reasoning) on at all times. Claude Opus 5 defaults to the adaptive mode, in which the model judges for itself how much thought a prompt needs. For Opus 4.8 and Opus 4.7, silence meant no thinking. The setting being omitted in each case is the `Thinking` field of `anthropic.MessageNewParams` in the Anthropic Go SDK.